Before a Claude Managed Agents session can be handed a goal and a grading rubric to work against, the developer has to opt in to the beta. This goal-and-rubric feature is called outcomes, and it is in beta on every model and on each of its platforms: the Claude API, Claude Platform on AWS, and Claude Models on Google Cloud (Anthropic managed). Opting in means using a beta header, and the exact value that outcomes require is `managed-agents-2026-04-01`.